**Which CloudTrail fields tell me that a call to my customer-managed key is legitimate?**

Check two fields under `userIdentity`. For a customer-managed key attached to an Enterprise Frontier Safeguards (EFS) workspace on Claude Platform (EFS is in beta), Anthropic's identity in AWS CloudTrail shows:

- `userIdentity.accountId` equal to `915198916910`
- `userIdentity.principalId` ending in `:anthropic-cmek`

Those values are specific to AWS CloudTrail. The general rule is that every call from outside your own team should come from the identity named on the setup page for your key's service. Anthropic's calls show up once the key takes effect, though not one per request. Should the log contain any other outside caller, contact your Anthropic account team.